Some tool parameters accept only a handful of values, as a temperature unit does. In a Claude API tool definition, such a closed list is declared with the JSON Schema keyword `enum`, for example `"enum": ["celsius", "fahrenheit"]`. Every input property, restricted or not, should also explain itself through a `description`. The tool as a whole needs a clear and descriptive `name`, of which `send_email`, `get_weather` and `search_database` are good examples.